Defining unanticipated problems (UP), reporting them, and reporting them to participants are handled under heading 8.4 of the protocol. Three headings precede it: efficacy assessments at 8.1, safety and other assessments at 8.2, and adverse events and serious adverse events at 8.3. These four divisions form Section 8, Study Assessments and Procedures, in the clinical trial protocol template `FDA-Clinical-Protocol-Template.md`, which Anthropic's anthropics/healthcare repository includes with its clinical-trial-protocol skill.